A successful save doesn't prove that an agent can reach its Model Context Protocol (MCP) server. In self-hosted Claude Managed Agents, an allowed hostname whose DNS answers are all private addresses leaves the saved agent without its MCP tools. The cause is the default rule for entries in `mcp.allowed_hostnames`: the server connects to an allowed hostname only at a public address.